**Keeping Claude working while a dev server runs**

Dev servers and log tailing are the cases that the Claude Code changelog gives for letting Claude continue its work while a Bash command is still running. Version 1.0.71 of Claude Code, Anthropic's agentic coding tool for the terminal, made this possible for any Bash command. The shortcut is Ctrl-b, and the feature is called background commands.